Certain Claude models on Microsoft Foundry run only on Anthropic infrastructure, so Azure hosting is not a choice for them. Claude Sonnet 4.6 (`claude-sonnet-4-6`) is one. Four Opus versions join it: Claude Opus 5.6 (`claude-opus-5-6`), 4.7 (`claude-opus-4-7`), 4.6 (`claude-opus-4-6`) and the deprecated 4.5 (`claude-opus-4-5`). The group also holds Claude Fable 5.2, 5.1 and 5 (`claude-fable-5-2`, `claude-fable-5-1`, `claude-fable-5`) and the limited-availability Claude Mythos 5.2, 5.1 and 5 (`claude-mythos-5-2`, `claude-mythos-5-1`, `claude-mythos-5`). All of them use the option called Hosted on Anthropic.